An audiology equipment supplier's developer has been handed the task of accepting Anthropic's healthcare agreement. She has refreshed the Claude Console a dozen times since yesterday afternoon, cleared her browser cache, and still sees nowhere to do it.

The browser isn't the likely cause. On Claude Models on Google Cloud (Anthropic managed), the **HIPAA compliance** card depends on the organization having active negotiated pricing with Anthropic, and after that pricing takes effect the card can take a day or more to appear. While waiting, she can confirm the other two requirements: the organization has no zero data retention (ZDR) arrangement, and she opened the Console with `roles/claude.admin`.

If the organization falls short of these requirements, or the card still doesn't show, she contacts her Anthropic account representative or the Anthropic sales team at `claude.com/contact-sales`. Enabling HIPAA readiness is permanent.